**My agent works on webpages and sometimes in desktop apps too. I thought I had to pick either the browser tool or computer use, and match their versions. True?**

Neither is required. The Claude API's browser use tool (`browser_toolset_20260801`) can sit in the same `tools` array as your own custom tools and other Anthropic-provided tools, including any version of the computer use tool that your model accepts.

The two work independently, which matters when you execute clicks. Browser coordinates are viewport pixels, while computer coordinates are desktop screenshot pixels, so a pair of numbers from one tool doesn't mean the same thing in the other. Use each call's `toolset_name`, which is `"browser"` for browser calls, to tell them apart. The browser use tool isn't currently available in Claude Managed Agents.